**Where does it go? Routing meeting data in a `/pre-meeting` prep doc**

The prep document built by the `/pre-meeting` skill of the Claude for Financial Advisors plugin has named parts, including Talking Points, Since We Last Met, Relationship Signals and Proposed Agenda. This guide gives the skill's routing rules for data from the meeting-intelligence tool (for example Zocks) and the CRM.

**Is it a firm-wide insight?** If the connector has an insights tool, firm-level results such as trending topics, sentiment and referral opportunities belong in Talking Points. They do not describe what changed for this household, so they stay out of Since We Last Met.

**Is it an insight or sentiment result tied to this client?** A household-scoped result goes to Relationship Signals.

**Is it other relationship material?** Relationship Signals draws first on the meeting-intelligence tool's AI results, summaries and insights, then on CRM freeform notes fields. CRM structured task and action-item fields are never used for it: the skill reasons that they track what's due, not what's true about the relationship, and that RIAs (registered investment advisers) use them inconsistently.

**Is only one system available?** Relationship Signals fills from whichever one is there, and an empty task list does not block it. With neither available, it reads "— pending [meeting-intelligence tool / CRM notes]" instead of being dropped.

**Is it an action item that is also a CRM task?** The two become one line carrying the CRM's status.

**Is it a Zocks-generated agenda or prep, or Zocks's Default Prompts?** None of these substitutes for the Proposed Agenda, which Claude writes itself from the gathered data.